**Keeping text, images and audio apart from tool output**

A Model Context Protocol (MCP) server that returns tool output to the model in a sampling request cannot place explanatory text, an image or an audio clip next to that output as a sibling block. Once a user message includes tool output, nothing else may share the message. The content type that triggers this MUST-level restriction is `tool_result`. The rule matters mainly to servers already using sampling (LLM generation requested through the client), since version 2026-07-28 of the protocol deprecated the feature. New projects SHOULD NOT take it up, and current users SHOULD move to calling LLM provider APIs directly.